Save it when you see it: the secret for verifying Claude Managed Agents webhooks appears a single time, at the moment the endpoint is created in the Console. It starts with `whsec_`. Once stored, it does not have to be passed around in Python code, because a client built as `client = anthropic.Anthropic()` picks it up from the process environment. The variable the SDK looks for is `ANTHROPIC_WEBHOOK_SIGNING_KEY`.